**Q: I assumed only 5-series Claude models could be given tool definitions now. Is our `claude-haiku-4-5-20251001` workload out of luck?**

That assumption is wrong, and `claude-haiku-4-5-20251001` supports tool definitions. On Claude Platform, defining tools is a stable feature that works with six 4-series models: `claude-opus-4-8`, `claude-opus-4-7`, `claude-opus-4-6`, `claude-opus-4-5-20251101`, `claude-sonnet-4-6` and `claude-haiku-4-5-20251001`. It also works with `claude-mythos-preview`. Two of those IDs end in a date and the rest do not, so copy them exactly. Your Haiku workload can send definitions in the top-level `tools` parameter of a Messages API request without switching models for that purpose.